A microbiology graduate student has just opened Claude for the first time and is about to drop in his whole project folder, including notebooks, draft figures and unpublished results, to see what happens. He has not thought about what role he wants the AI to play.

The Claude Academy course AI Fluency for Scientists (beta) advises a step before that. Its opening section, "Lay the groundwork", tells scientists to develop a plan before giving an AI their work. The plan covers how they will collaborate with the AI and what data they feel comfortable sharing with it. By the end of the section, the student would understand different approaches to collaborating with AI and have rules for what he wants to share. A later exercise, on speaking to Claude, asks him to pick a problem that those rules allow him to discuss.